**Where test effort should and should not go**

One-off scripts, framework code and trivial getters/setters are the three kinds of code that Anthropic's Engineering plugin advises leaving out of test coverage. Effort goes instead to five priorities, namely data integrity, security boundaries, edge cases, error handling and business-critical paths. Both lists belong to the plugin's testing-strategy skill, whose stated aim is to design testing strategies that balance coverage, speed and maintenance.